Before agreeing to a first meeting, a transformation lead at a consumer-goods company wants two estimates for her plan: how long until something is live, and how much staff time might come back. Anthropic's case study of Duvo, which builds Claude-based operations agents, gives an average for each. Duvo goes from first conversation to production deployment with measured savings in eight weeks on average. On staff time, Duvo's team estimates that about 40% of team capacity is freed up on average by reducing manual work, across enterprise procurement, supply chain, and retail operations. The capacity number is Duvo's own estimate, and both figures are averages, so neither is a commitment for a particular company.